A code reviewer at a solar-panel installer flags a pull request. The new calls that upload roof diagrams and register the agent's quoting instructions lack the opt-in header that appears on every agent and session call nearby. "Did you forget it?" the comment asks.

Nothing was forgotten. The Files API (`/v1/files`) and the Skills API (`/v1/skills`) on Claude Platform are out of beta and need no `anthropic-beta` header. The Managed Agents endpoints differ: they require `anthropic-beta: managed-agents-2026-04-01`, except for memory store endpoints, which use `agent-memory-2026-07-22` instead.

What Files and Skills requests still require is the pair common to all endpoints: an `anthropic-version` header and an API key, sent in `x-api-key` or as `Authorization: Bearer <key>`. A complete set of headers for listing skills looks like this:

```
GET /v1/skills
anthropic-version: 2026-10-21
Authorization: Bearer <key>
```